**Q: My agent's commands ran fine in the cloud sandbox, but on our self-hosted worker it can't find the language runtime it was using. Did I miss a setting that brings in Anthropic's toolset?**

What you're seeing is expected in Claude Managed Agents (beta). A cloud environment gives each session a Linux container with common languages, databases, and utilities already installed. A self-hosted sandbox doesn't include those preinstalled runtimes and packages. It contains whatever your worker provides and nothing more, the worker being the program you run to carry out the agent's bash and file tool calls. Work out which runtimes and packages the agent's commands call, then make sure your worker provides each of them.